Oksana, a developer at a logistics firm with a corporate proxy, has written `MyNetworkHandler`, a subclass of `INetworkConnectionHandler` whose `onProxyDetectComplete` callback sets `g_proxyDetected`. She still has to attach it to the Zoom SDK and wait for it.

The Windows Meeting SDK example in the Zoom plugin (Anthropic's knowledge-work-plugins repository) obtains an `INetworkConnectionHelper*` through `CreateNetworkConnectionHelper(&networkHelper)`, registers the handler on it, and then waits:

```cpp
INetworkConnectionHelper* networkHelper = nullptr;
CreateNetworkConnectionHelper(&networkHelper);

if (networkHelper) {
    networkHelper->RegisterNetworkConnectionHandler(new MyNetworkHandler());

    while (!g_proxyDetected) {
        MSG msg;
        while (PeekMessage(&msg, NULL, 0, 0, PM_REMOVE)) {
            TranslateMessage(&msg);
            DispatchMessage(&msg);
        }
        std::this_thread::sleep_for(std::chrono::milliseconds(100));
    }
}
```

Each pass pumps Windows messages with `PeekMessage` (using `PM_REMOVE`), `TranslateMessage` and `DispatchMessage`, since processing those messages is critical for SDK callbacks, and then sleeps 100 milliseconds. The loop ends after `onProxyDetectComplete` arrives. Oksana runs this after `InitSDK` and before authentication.